**Q: I'm on a recent Claude Code build where heap snapshots leave out message text, so it's fine to post my `.heapsnapshot` on a public issue now, right?**

No. Don't share the `.heapsnapshot` file or attach it to a public issue on any version. It's true that on Claude Code v2.1.359 or later the snapshot from `/heapdump` omits message text, but it still includes names from your data, such as file names. It holds even more in two cases: if you ran `/heapdump --with-text`, or if your version is earlier than v2.1.359, the file also contains your full conversation and credentials. For a bug report, attach only the `-diagnostics.json` file that `/heapdump` writes next to the snapshot, which has no conversation content or credentials.